**Running the road trip planner app**

The road trip planner app from Anthropic's `claude-quickstarts` repository starts with `npm run dev` and is served at http://localhost:3000. On page load it creates one Claude Managed Agents session per browser and tracks it with the cookie `roadtrip_planner_session_id`. Creating the session at load time means the agent's sandbox is warm before the user asks a first question.

```bash
npm run dev
```